**Stop timeout for `--defer-shutdown-max-min <n>`**

`--defer-shutdown-max-min <n>` (Claude Code v2.1.238 or later) lengthens the stop timeout a Claude Code self-hosted runner needs, which is how long the host waits after `SIGTERM` before killing it. The timeout must be at least the `n` minutes plus the post-release grace plus the drain. Defaults are 75 seconds of grace and up to 80 seconds of drain, so allow `n` minutes plus 155 seconds. At startup the runner prints the sum after `Size the stop timeout to at least`. Self-hosted environments are in public beta on Team and Enterprise plans. For `n` of 10 in Docker Compose:

```yaml
stop_grace_period: 755s
```